The cleaned-opener experiment was a measured attempt, within a cost-reduction search for a Claude app, to save money by rewriting the start of an agent's prompt. The dated opener forced plan files, a re-read after every edit and a full test suite after every change. An audit rated its cleanup an obvious cost win, with a point prediction of about a 32% cut for the cleaned version. It saved nothing. Both cleanup cells (tested configurations) came in above the ceilings of their 80% cost intervals, ranges that had been registered before the runs.